**Unsubscribing from a Zoom Apps SDK event**

To stop listening to an event such as `onMeeting`, a Zoom app holds on to the function it registered. Assigning the handler to a variable lets the app use one and the same function for both subscribing and unsubscribing. The variable goes to `zoomSdk.addEventListener` first, and when the listener should go away, the app supplies the event name and that variable to `zoomSdk.removeEventListener`.

```javascript
const handler = (event) => {
  console.log('Meeting event:', event);
};
zoomSdk.addEventListener('onMeeting', handler);

zoomSdk.removeEventListener('onMeeting', handler);
```